An engineering manager named Tomás reviews each tool that his developers ask to add. This week a developer wants a Claude Code add-on for Salesforce work, and Tomás asks a simple question: does anyone know who made it?

The marketplace page for the Salesforce Development plugin answers that with its developer tier, which is shown as Verified. The Claude marketplace defines the label this way: "Verified plugins come from developers whose identity Anthropic has verified." So the label tells Tomás that Anthropic has verified the identity of the developer behind Salesforce Development, the plugin for building apps and agents on the Salesforce Platform. The definition is about who the developer is. To learn what the plugin contains, Tomás reads the skills, commands, agent and hooks that the same page lists.